A tutoring app runs self-hosted Claude Managed Agents on Kubernetes. After the team capped how many clients could be connected at once, pods began restarting at busy hours, when many students were streaming replies.

The cap is `server.max_connections` (`CMA_SERVER__MAX_CONNECTIONS`), the most connections that the server holds open at once on its listening address, `server.addr`. Its default of `0` means no limit. Once a limit is reached, a new connection waits until another one closes or its own client gives up.

Event streams, worker polls, and health probes all count toward that number. A full server therefore makes probes wait too, and the kubelet restarts a pod whose probes wait too long. The team can raise the value to leave room for all three kinds, or return it to `0`.